**Q: Commits per hour are way up and the latest trunk build shows no failures so far, though it's still running. Safe to call this a merge wave and close out?**

Not yet. The merge wave check in the fictional example merge-queue reference of Anthropic's On-Call Kit (anthropics/oncall-kit) requires a high commit rate plus a latest trunk build that has finished green. When both hold, the situation is a wave and not an incident, and triage should say so and stop. While that build is still running, the answer is unknown. In the reference's words, "absence of failures on an unfinished build proves nothing." Your case has the commit rate but lacks the finished green build.